Ten project channels in a university research lab's Slack need identical settings for @Claude, the agent that responds when tagged in chat. The lab manager, Henrik, is about to configure them one after another. One channel, used by the imaging group, works from a different code repository than the others.

Henrik can skip most of that work. For shared configuration, the `config-guide` skill in Anthropic's claude-tag-troubleshoot plugin recommends workspace agent scopes over per-channel agent scopes; @Claude settings inherit from organization to workspace to channel. If ten channels need the same setup, the skill says to configure one workspace agent scope. Channel agent scopes should be created only for genuine per-channel differences, such as a different default repo or a channel-specific instruction. Henrik therefore puts the common settings in a single workspace agent scope and adds one channel agent scope for the imaging group's default repo.